# Two network boundaries in Claude Desktop on 3P

Network access in Claude Desktop on third-party (3P) is governed at two places, and the two work independently.

The first is the **perimeter firewall**. It belongs to your corporate network and decides what the device can reach. The app's own hosts are allowed here, and the exact set varies with the inference provider, the settings, and the features that are switched on.

The second is the **agent egress allowlist**, which an admin sets with the `allowedEgressHosts` key. It decides what the agent's web-fetch and shell tools can reach. It can't override the firewall: a host listed in `allowedEgressHosts` stays unreachable if the perimeter firewall blocks it.

The agent egress allowlist doesn't cover everything that leaves a device. The main cases divide as follows:

| Traffic | Path |
| - | - |
| Web Fetch in the Claude tab | Agent egress allowlist, then firewall |
| Sandboxed shell commands | Agent egress allowlist, then firewall |
| Inference | Firewall, not blocked by the allowlist |
| Hooks that run a command | Firewall, not blocked by the allowlist |
| Unsandboxed shell commands | Firewall, not blocked by the allowlist |
| Web Fetch in Code sessions | Firewall, not blocked by the allowlist |

Inference shows why the distinction matters. The hosts of the configured inference provider must be allowed on the firewall, and conversation content travels to the one whose purpose is model inference. When the provider is a gateway, that is the host of `inferenceGatewayBaseUrl`. Because `allowedEgressHosts` doesn't block inference traffic, the firewall is the boundary of the two where this host has to be permitted.